An LLM gateway for Claude Desktop may meet keys it has never seen in the part of a request that supports the model provider's Auto mode review. That is expected, since different Claude Desktop versions can put different contents there. The right handling is to accept such keys at any position in the field and forward them. The field in question is `safeguards`, a top-level member of the request body.